Someone who wants to build a Jotform survey, revise it, share it, control how responses are collected and then look through permitted replies can do so through a Claude plugin. That plugin is called Survey Builder. Its maker is Jotform Inc., and it appears among the plugins in the Claude marketplace.